An `ask` evaluated permission on a Claude Managed Agents tool call means that the call is paused until the client allows or denies it. Reconnecting to the session does not remove this duty. The client answers paused calls on the live stream, and it also answers any `ask` in the event history that has no confirmation and no result. In the Anthropic Java SDK, the answer is a tool confirmation event:

```java
client.beta().sessions().events().send(session.id(), EventSendParams.builder()
    .addEvent(BetaManagedAgentsUserToolConfirmationEventParams.builder()
        .toolUseId(toolUseId)
        .result(BetaManagedAgentsUserToolConfirmationEventParams.Result.ALLOW)
        .build())
    .build());
```

`Result.DENY` refuses the call.